**Can I lock a project's cost code in Claude so nobody changes it?**

You can't. Project tags in Claude Enterprise (beta) have no lock. Anyone who can edit a project can change that project's tags, for example switching `cost_code` from `CC-1042` to another value. The same people can also clear a tag, unless the tag is marked as required.

Two things limit the effect of an edit. An owner can create the tag with "Predefined values only" so that users choose from a set list. Also, changing a tag doesn't rewrite past spend, because usage stays under whatever tag the project had at the time.